# Troubleshooting: a Claude Messages API reply is shorter than expected

**Symptom.** The text returned by `POST /v1/messages` seems cut off, or it is an empty string.

**First check.** Read `stop_reason` in the response, which records why the response stopped.

*The value is `max_tokens`.* The response ran into a cap on generated tokens, either the `max_tokens` limit set in the request or the model's own maximum. Different models have different maximum values for that parameter.

*The value is `model_context_window_exceeded`.* This is a separate limit. The model reached the end of its context window.

*The value is `stop_sequence`.* The model generated one of the custom strings that the request listed in `stop_sequences`. A response field, also named `stop_sequence`, shows which one. It is a string or null, and in this case it is non-null:

```json
{
  "stop_reason": "stop_sequence",
  "stop_sequence": "END"
}
```

*The value is `tool_use`.* The model stopped because it called one or more tools.

*The value is `end_turn`.* No limit was involved. The model reached a natural stopping point, which can come before `max_tokens` is used up.

**Why counting visible text misleads.** The `usage` object reports the token counts that Anthropic's API uses for billing and rate limits. The API transforms a request into a format suited to the model and parses the output before returning it, so these counts don't map one-to-one to what is visible. An empty string response still has non-zero `output_tokens`. A request that uses server tools can call the model more than once, so `usage.output_tokens` can even exceed `max_tokens`.